**Commentary that arrives after the goal replay has ended**

An amateur football streaming site overlays short match notes written by Claude, but viewers see them late. The developer wants quicker replies and expects to have to move the C# code over to beta types.

Fast mode is the feature to try, and it needs no such move. In the Claude C# SDK, setting `Speed = Speed.Fast` on `MessageCreateParams` enables it, and the call uses the non-beta `client.Messages.Create`.

```csharp
var response = await client.Messages.Create(new MessageCreateParams {
    Model = "claude-opus-5-5", MaxTokens = 4096,
    Speed = Speed.Fast,
    Messages = [new UserMessageParam { Content = matchEvent }],
});
```

The example runs on `claude-opus-5-5`; check fast mode's model list before using a different model. `Speed` comes from `Anthropic.Models.Messages`. The beta namespace defines the same name, so importing both namespaces makes it ambiguous (CS0104).